Stock-forecasting agents at a craft brewery run on Kubernetes, and the platform engineer has five mail details to enter: server, sender, recipients, login and password. He expects one block to hold them all.

A self-hosted Claude Managed Agents server splits them. It uses these details for risk detection, which emails alerts about high-risk sessions and paused agents. On Kubernetes and Docker Compose, every email setting except the password goes in the settings file. On Kubernetes, that means under `config` in the existing `server` block:

```yaml
server:
  config:
    mail:
      host: smtp.example.com
      from: cma-server@example.com
      recipients:
        - alerts@example.com
      username: mailer
```

The password, `mail.password`, is environment-only. It is set as `CMA_MAIL__PASSWORD`, which on Kubernetes is added to the `cma-server-keys` Secret, or to the Secret named in `server.secretName` if that is set. On Docker Compose, it goes in `.env` in single quotes:

```text
CMA_MAIL__PASSWORD='your-password'
```

A server restart follows.